# Help desk script: "I'm traveling and Claude stopped working"

Use this script if your Claude Enterprise organization has turned on its IP allowlist, a beta feature that permits the apps it covers only from listed IP ranges. Owners and primary owners can set it up, and its purpose is to make a stolen sign-in much harder to use.

**Confirm the symptom.** Ask the caller what is on screen.

- On the web or in the desktop apps, the block is a page titled **Your current network can't access this organization**.
- In Claude Code, it is a 403 API error that says `Your IP address isn't in this organization's allowed range.`

**Ask how they are connected.** A phone on mobile data, home Wi-Fi, and a laptop off the VPN all stay blocked until they connect through a listed network. If the company VPN's addresses are on the list, have the caller join it and retry.

**Answer the usual follow-ups.**

*"Is my account disabled?"* No. The caller can still sign in and use other organizations or a personal account. The block concerns this organization.

*"Claude was in the middle of a task in a chat."* A task under way when the block began can continue for up to 24 hours. The caller can't open or control that chat from outside the list.

*"I'm an owner, so why am I blocked?"* The list covers the entire organization, owners included. If the optional way back in for owners was enabled to avoid lockout, an owner on an unlisted network can reach the allowlist settings only.